A university lab coordinator keeps a short record of each tool her teaching assistants use. One assistant asks to add something to Claude that plots typed formulas, and the coordinator wants to write down what it is made of and which outside address it contacts.

The tool is Graphing Calculator, a plugin in the Claude marketplace, and its listing answers both questions under the heading "What's included". Two components appear there. The first is "Pagespool for gnuplot", which the listing says connects to api.pagespool.com. The second is named graphing-calculator, and its description says to use it when someone wants the graph of a formula.

Her record can therefore show two entries: "Pagespool for gnuplot", with api.pagespool.com as the address it connects to, and graphing-calculator. The listing is at claude.com/marketplace/plugins/graphing-calculator.